# Design note: network boundaries around the self-hosted Agent Proxy pod

**Context.** Claude Code's self-hosted Agent Proxy holds runner and session tokens that the Anthropic API accepts directly. In Kubernetes it exposes two ports: a listener for runners (8443 in the example manifests) and a health listener (8081). This note sets out how each direction of traffic is treated.

**Addressing.** Runners need an address that survives pod replacement, so a Service or an internal load balancer fronts the pod. The pod itself gets no public address.

**Inbound is narrow.** Only runners, or the TLS terminator placed in front of the listener, may reach the listener. Only monitoring, probes and load balancer health checks may reach the health listener. A NetworkPolicy carries these rules, and the cluster's network plugin has to enforce it for IPv4 and IPv6 alike. Runners outside the cluster come in through an internal load balancer, whose source rules are additionally limited to the runners' network.

**Outbound is open, with exceptions.** Egress stays open, and the ranges that sessions don't need are blocked. In the policy, those ranges go under `except` in each address family:

```yaml
- to:
    - ipBlock:
        cidr: 0.0.0.0/0
        except:
          - <blocked-range>
    - ipBlock:
        cidr: ::/0
        except:
          - <blocked-ipv6-range>
```

The list includes the cluster's pod range, its Service range, node addresses and API server addresses. The cloud metadata address joins the list unless the pod's identity relies on it.

**Variations.** A team that needs an allowlist includes the outbound paths documented for the proxy machine, leaving out `claude.ai` and `downloads.claude.ai`. A pod with its own cloud identity must still be able to reach the endpoint that serves its credentials.